To judge how large his prompts are, a developer at a publishing house has been dividing character counts by a rough constant. His tool sends long manuscripts to Claude Sonnet 5.5, and he would prefer a real figure to a guess.

The Anthropic Python SDK has a token counting method for this. He calls `client.messages.count_tokens` with the model ID and the message list, then reads `input_tokens` from the result. A small helper wraps the call:

```python
import anthropic

client = anthropic.Anthropic()

def count_tokens(messages):
    """Count tokens for a given message list."""
    result = client.messages.count_tokens(model="claude-sonnet-5-5", messages=messages)
    return result.input_tokens
```

The `messages` argument is a list of entries with `role` and `content` keys, the same shape that he passes to `client.messages.create`. The number that comes back is the count of input tokens for that list, which replaces his character-based estimate.